**The `--beta` flag of `drop_block_probe.py`**

`--beta <value>` adds a beta value to the requests that `drop_block_probe.py` sends. The Python probe, which tests preserved thinking on models such as Claude Fable 5.1, includes `thinking-binding-controls-2026-08-01` on every request without being told, so the flag is meant for other betas that production requests carry.

```text
python3 shared/preserved-thinking-migration/drop_block_probe.py --self-test --model <the target model id> --yes --beta <value>
```

On the Claude API, the command without `--beta` is enough.